# Post-incident review: an unpinned MCP tool list after the Claude Fable 5.2 cutover

**Scenario.** An internal assistant calls the Messages API, builds its own `messages` array and reaches a ticketing server through the MCP connector. After moving from `claude-fable-5-1` to `claude-fable-5-2`, some conversations began failing with 400 errors from the prefix check, which rejects thinking blocks sent back after `system`, `tools` or earlier messages have changed.

**What the team had done.** Before cutover, it ran the prefix check failure test against Claude Fable 5.1. Testing the model in current use (Claude Fable 5.1 or Claude Opus 5.5) is the right way to find edits before production traffic switches, and the run was clean.

**What that run could not show.** The server's tool list was not pinned and changed between requests. Claude Fable 5.1 and Claude Opus 5.5 thinking blocks don't treat such a change as an edit, but Claude Fable 5.2 blocks do. An unpinned MCP tool list calls for a second test run against `claude-fable-5-2`.

**Mitigation.** The team set `thinking.block_binding.prefix_mismatch_behavior` to `"drop_block"`, so affected blocks were dropped and requests continued without that reasoning. The setting needs this header value:

```text
anthropic-beta: thinking-binding-controls-2026-08-01
```

That header also makes `input_transformations` list blocks dropped on a switch to a model that can't read them, with `reason: "model_binding_mismatch"`.

**Follow-up.**

- Pin the server's tool list, then return to the default, `"error"`, which suits production when a mismatch can only be a bug in the code. `"drop_block"` is a stopgap, because dropping blocks can raise output tokens.
- Watch conversations carried over from Claude Fable 5.1. They can continue on Claude Fable 5.2, but can get the 400 error if `system`, `tools` or earlier messages were changed in them.